**Q: My cost calculator for the Claude API assumes prompt cache reads are always 10% of the input price. Still safe?**

No, the price of a cache hit (reading a prompt prefix from the prompt cache) differs by model, so your calculator needs a per-model multiplier on the base input price:

- **0.025x:** Claude Fable 5.2, Claude Mythos 5.2, Claude Fable 5.1 and Claude Mythos 5.1
- **0.05x:** Claude Opus 5.6, Claude Opus 5.5, Claude Sonnet 5.6 and Claude Sonnet 5.5
- **0.1x:** every other Claude model, as the standard multiplier

A flat 10% would overstate cache reads on those eight models. Claude Opus 5.6 has a base input price of $4 per million tokens, so 10% predicts $0.40, while its real cache hit price is $0.20.